**Making a subagent lifecycle hook match exactly one plugin agent**

If a Claude Code hook should fire for a single plugin subagent and no other, write its matcher with anchors, as in `^my-plugin:db-agent$`. The anchors are needed because plugin subagents are identified by a scoped name like `my-plugin:db-agent`, and the colon in that name causes it to be treated as an unanchored regular expression. Subagents defined at the project or user level are identified differently: you match them by their frontmatter `name`. These rules govern the `matcher` of the `SubagentStart` and `SubagentStop` events in `settings.json`, which fire when a subagent begins and completes.